**Which Anthropic domain do I allowlist so the Claude button's logo loads?**

*I assumed the logo comes from an Anthropic CDN, so I'm about to edit our Content Security Policy.*

No Anthropic host is needed to show the button. In Claude Platform OAuth (beta), the button is an `<a class="claude-button">` element that you place wherever it should appear, and the logo is inline SVG inside that element. This outline shortens the path data:

```html
<a class="claude-button" href="/auth/claude">
  <svg xmlns="http://www.w3.org/2000/svg" viewBox="0 0 24 24" width="20" height="20" aria-hidden="true">
    <path fill="#D97757" d="..."/>
  </svg>
  Sign in with Claude
</a>
```

The `href` points to your own back-end route that starts the sign-in. One separate case does involve the policy: if you submit a form to that route and have a `form-action` directive, add `https://auth.claude.com` there.